Marek brokers the sale of small businesses. A buyer has emailed a letter of intent as an attachment, and the thread around it holds revised prices that Marek usually copies into his valuation spreadsheet by hand.

Claude for Outlook takes part in cross-app mode, the feature of the Claude add-ins for Microsoft 365 that lets Claude read from one app and change another. Marek can open the attached letter of intent in Word with the Outlook thread already loaded as context, so Claude knows the negotiation while he works on the document. He can also ask Claude to pull figures from the email thread into an open Excel model. In Outlook, Claude works only with the email or event that is currently open, so that thread has to be open. "Let Claude work across files" must be on in each add-in, with a direct Claude sign-in on a paid plan.